**Q: If Okta doesn't send group info to Claude, existing users just keep their access until I fix it, right? We're on JIT with group mappings.**

No, they lose it. Under just-in-time (JIT) provisioning with **Enable group mappings** turned on, Claude removes a user from the organization at their next login if the sign-in includes no mapped group. That's exactly what happens when the Okta SAML app lacks the Group Attribute Statement named "groups," because every sign-in then arrives with no group information. To prevent it, add the "groups" statement to the Claude app in Okta and make sure its filter includes every Okta group that you map to a Claude role or seat type.